**Worked example: flagging a low liability cap**

The contract-review skill in Anthropic's Small Business plugin has a sample review of a made-up SaaS agreement for a 12-person consulting firm paying USD 2,400 a year, billed monthly. Its first red flag, meaning a term to push back on before signing, shows the steps that each red or yellow flag takes.

*Step 1: quote the clause verbatim.*

> "IN NO EVENT SHALL VENDOR'S LIABILITY EXCEED THE AMOUNTS ACTUALLY PAID BY CUSTOMER IN THE THREE (3) MONTHS PRECEDING THE CLAIM."

*Step 2: explain the problem plainly.* Three months of fees comes to USD 600. If a vendor data breach exposed client data, the firm's recovery would be capped at that amount regardless of actual damages. The example calls this inadequate for a consulting firm handling client information.

*Step 3: give an "Ask for" recommendation.* The firm should seek a cap at 12 months of fees paid (USD 2,400), or a fixed floor of USD 50,000 for data security incidents. As with most flags in the example, replacement wording is supplied:

> "Vendor's total liability shall not exceed the greater of (a) fees paid in the twelve (12) months preceding the claim or (b) USD 50,000 for claims arising from data security incidents."

The same issue returns later in the review's negotiation playbook, a table with Flag, Ask and Framing columns that pairs each requested change with a line to say to the vendor. For the liability cap the line is: "We handle client data — we need the liability cap to reflect actual risk".